A paralegal in her first month on a commercial team has to mark up an NDA and is unsure when to change a few words and when to rewrite a sentence.

The nda-review skill in Anthropic's commercial-legal plugin (repository anthropics/claude-for-legal) gives Claude an order of preference that answers her question. A word is replaced before a phrase, as in "twelve (12)" becoming "twenty-four (24)". A phrase is replaced before a sentence, as in "paid by the Buyer" becoming "paid and payable by the Buyer". A subclause is restructured before the sentence is replaced, for example by adding "(a)" and "(b)" to split a compound condition. A sentence is replaced before the clause.

Each step is the smaller option, and the default is the smallest edit that achieves the team's playbook position. The skill holds that surgical edits are faster for the counterparty to read, understand and accept.